**The model picker in Claude's voice mode**

The model picker in Claude's voice mode lets a user change models in the middle of a spoken conversation. Since the beta update of July 23, 2026, the choices are Claude Opus, Claude Sonnet and Claude Haiku. Access depends on the plan: Claude Opus and Claude Sonnet are available in voice mode only on paid plans, while the Free plan includes Claude Haiku.